**For a Zoom SDK app, I sign the token with the SDK Key, don't I?**

No, signing is the job of the SDK Secret. The Marketplace reference in the Zoom plugin, a partner-built Claude plugin in Anthropic's knowledge-work-plugins repository, lists two credentials for Zoom SDK apps, and each plays a different part in the JWT (JSON Web Token). The **SDK Key** is used in the JWT payload. The **SDK Secret** is used to sign the JWT, and it must be kept secret. In the Zoom App Marketplace portal, the pair falls under the **App Credentials** section of app configuration, which also covers the Client ID and Client Secret used by OAuth apps.